Before letting her junior analysts use a new tool, Priya, a finance manager at a logistics firm, wants to know the order in which it works, from the first question to the finished file. The `/build-dashboard` skill in the Data Analyst plugin (`data`) of Anthropic's anthropics/knowledge-work-plugins repository sets out a seven-step workflow for Claude. First it understands the dashboard requirements, and second it gathers the data. Third, it designs the layout, and fourth, it builds the HTML dashboard as a single file. The fifth step implements the chart types with Chart.js, a JavaScript charting library, and the sixth adds interactivity such as filters and sortable tables. The seventh step saves the file and opens it in the browser. Priya can therefore tell her team that purpose and data are settled before any layout or code is written.